**Scoring retrieval and final answers separately**

A retrieval augmented generation (RAG) system has two things to measure: whether it fetches the right chunks of text, and whether its final answers are correct. The Claude Cookbook's RAG guide (published July 2, 2024) covers both with five metrics split four and one. Answer correctness across the complete pipeline gets a single number, End-to-End Accuracy. Retrieval quality gets four numbers, named Precision, Recall, F1 Score and Mean Reciprocal Rank (MRR).